The code in Anthropic's commerce agent blueprint, a set of reference implementations for shopping and merchant agents, deploys where a company already builds with Claude. Anthropic lists four such places: the Claude API, Amazon Bedrock, Microsoft Foundry and Google Cloud Vertex AI. A team can deploy the blueprint's code on whichever of them it uses.